**Worked example: two weeks of mail at Okonkwo Mechanical**

The ap-processor skill in Anthropic's Small Business plugin illustrates bill intake with Okonkwo Mechanical, whose accounts-payable (AP) mail label held 23 messages over two weeks. Intake produced 19 extracted bills, 2 vendor-portal links with no document and 2 statements.

**The statements.** A vendor statement lists open invoices. The skill uses it for reconciliation, to find invoices that are missing, and never creates entries from it.

**The duplicate.** Ferguson invoice 88231 arrived as a PDF and again on the monthly statement. The skill's duplicate check runs before coding and flags a bill when any one of three conditions holds:

1. Same vendor and same invoice number, which the skill calls "a duplicate, full stop."
2. Same vendor and same total, invoice dates within 5 days, and no invoice number on one copy.
3. Same vendor and total already staged or paid in the ledger in the last 90 days.

Suspected duplicates are shown as pairs with both sources named, and the owner decides. Nothing is deleted by the check, since some vendors legitimately bill identical amounts monthly.

**The uncertain totals.** Three totals were low-confidence, all from photos taken in the truck. The skill tags a field low for glare, cropping, handwriting or a total that does not add up against the lines, medium when it is read from an image but internally consistent, and high for machine-readable text or a number that does add up. Low-confidence money fields are surfaced by vendor and invoice number and cannot be used to build a payment run before the owner confirms them.

**The report to Ray.** It listed 19 bills, USD 41,208 readable, 3 totals for him to check, 2 portal invoices to download and 1 likely duplicate to confirm.